**Q: Does every refusal come with fallback credit that any retry can use?**

Neither half of that is safe to assume. On Claude Platform, fallback credit is redeemed through a credit token on a refusal, and a refusal has that token under certain conditions. The retry has conditions too, because there are things it must match.

The "Fallback credit redemption" reference page spells out when a refusal has a credit token and what a retry must match. It also describes how each mode and each platform handles redemption. Check whether your refusal has a token, build the retry to meet the matching requirements, and read the handling for the mode and platform you run on.